Each string in `details_to_extract`, a Python list used as a pattern for legal summarization with Claude, names one category of information and puts its sub-items in parentheses. Two entries from the sublease agreement example show the shape:

```python
details_to_extract = [
    "Parties involved (sublessor, sublessee, and original lessor)",
    "Term and rent (start date, end date, monthly rent, and security deposit)",
]
```

The list records the key points a developer wants Claude to pull from the document. The full sublease example holds six such strings.